**Advisor tool pairings by executor family**

Pairing guidance for the advisor tool (Claude API, beta) starts from the executor, the model that carries out the task and consults an advisor model for strategy.

- **Sonnet executor on complex tasks:** an Opus advisor keeps total cost similar or lower, and a Claude Fable 5.2 advisor gives the largest quality lift.
- **Haiku executor:** an Opus or Fable advisor raises intelligence. Cost is higher than with Haiku alone but lower than switching the executor to a larger model.

Actual results depend on the task, so evaluate the pair on your workload.